Dmitri orchestrates several subagents against one MCP shopping server. Two of them should fill the same cart, while a third compares prices in a cart of its own. With state bound to the connection, he has no clean way to express that split.

SEP-2567, the Model Context Protocol proposal created on 2026-03-11, addresses this with explicit state handles, which are server-minted IDs that the model carries between calls. The model decides what is shared and what is isolated, and an agent orchestrator can share application state or keep it separate as needed. Dmitri can pass one `basket_id` from `create_basket()` to the two cooperating subagents and let the third call `create_basket()` for another. The same design makes list endpoints cacheable across what used to be session boundaries.